**Q: New to `/claude-api hillclimb`. Each round normally records its edit, so what gets recorded when a round only sorts failures, and what comes after?**

A: In the Claude API eval hill-climbing workflow, the categorization round writes its bucket counts to `vN/change.md` (in that round's directory) in place of a content diff. A bucket is a root-cause group, and the user is told how many of the remaining failures aren't artifact gaps and what each cluster needs. Work is then dispatched per bucket instead of running one more content round against all failures:

- **Artifact gap:** keep iterating on content.
- **Grader disagreement:** fix the grader and re-grade every variant.
- **Harness / infra:** fix the harness.
- **Structural:** reorganize the content being tuned.
- **Variance:** report best-so-far, then offer more reps or a new target.